**The /update --comprehensive command**

`/update --comprehensive` is the deep-scan command in Anthropic's productivity plugin. It scans email, calendar and chat, flags missed todos and suggests new memories. The plugin's README presents it as a morning sync with this example:

```
You: /update --comprehensive

Claude: [Scans email, calendar, and chat for new action items]
        [Flags: "Budget proposal review is due tomorrow — still open"]
        [Suggests: "New person mentioned in 3 threads: Jamie Park,
         Design Lead — add to memory?"]
        [Updates stale tasks and fills memory gaps]
```